Before a Claude Code configuration file is rolled out to a whole organization, it should be tried out locally, according to the tips in the settings examples README of the anthropics/claude-code GitHub repository. An administrator runs that local test by applying the configuration to any of three files: `managed-settings.json`, `settings.json` or `settings.local.json`.